The on-call runbook at a ski resort's lift-pass shop has a gap: nobody has written down what to do when new signing keys arrive for the agents that reissue passes. Those agents belong to a self-hosted Claude Managed Agents deployment, whose signed workload authorization grants are accepted by a Keycloak realm.

Keycloak holds the deployment's key set in two places, and both need the new set at once:

1. The **JWT Authorization Grant** identity provider, where the set is pasted into **Validating public key**.
2. The deployment's client, where the set is imported as a **JSON Web Key Set** on the **Keys** tab.

The runbook needs a third line. After both replacements, open the **Settings** tab of the deployment's client and click **Save**. If that click is skipped, a key that was removed from the set can keep working.